Signing an organization's members out everywhere became possible through the Anthropic TypeScript SDK on 2026-11-05. Error reporting expanded that day as well: External Key validation failures got their own error codes, and ramp limit errors got one too. The release that delivered all three changes was version 1.6.0.